**Dropping a response instead of appending it**

Most agent loops add every response to the history, but an async tools loop on the Claude Messages API needs one more branch. Two conditions trigger it together. First, the response includes a `server_tool_use` or `mcp_tool_use` block whose `id` no later block references as `tool_use_id`. Second, the response stopped for some reason other than a pause (`pause_turn`) or a tool request (`tool_use`). In that case, the response stays out of the `messages` array of the next request. A `stop_reason` of `max_tokens` falls under this rule.